While assembling the prompt for a plant nursery's support chat, a developer reaches the paragraph that gives the assistant its name and personality, and wonders whether to add it to the list of strings being merged.

It stays out. In Anthropic's Python insurance chatbot for Claude Opus 5.6, that role description is the `IDENTITY` constant, which serves as the system prompt and begins "You are Eva, a friendly and knowledgeable AI assistant for Acme Insurance Company." The merged string contains only static context (company and product facts), examples and guardrails:

```python
TASK_SPECIFIC_INSTRUCTIONS = " ".join(
    [
        STATIC_GREETINGS_AND_GENERAL,
        STATIC_CAR_INSURANCE,
        STATIC_ELECTRIC_CAR_INSURANCE,
        EXAMPLES,
        ADDITIONAL_GUARDRAILS,
    ]
)
```

The split follows Anthropic's recommendation to write the bulk of prompt content inside the first `User` turn, with role prompting as the only exception. The nursery's persona paragraph therefore becomes the system prompt, and plant facts, samples and rules are joined separately.